**So the Cloudflare connector for Claude is read-only, right? Just lookups in docs and maybe viewing my DNS records?**

No, it can change things as well as view them. With the Cloudflare connector for Claude, you can search the Cloudflare API and its documentation, and then read, create, update or delete resources in your Cloudflare accounts. The resource types named in its Claude marketplace listing are Workers, DNS, R2, D1, KV and Zero Trust, and the listing adds "and more," so that set is not exhaustive. Viewing a DNS record is one case of reading, but creating, updating and deleting are equally in scope. The listing also refers to accounts in the plural.